**Path A and path C1 feature rows in the claude-for-manufacturing geometry estimate**

Path A and path C1 are the two values of `geometry_path` in the claude-for-manufacturing geometry estimate contract that describe geometry arriving without a drawing. Path A means text specifications only, and all of its feature rows have `reading_basis` set to `from_text`. Path C1 means a STEP or other 3D file. A C1 row read from a STEP file has no tolerance to read, so its `tolerance` is null, its `reading_basis` is `unreadable_flagged`, and it appears on the `unreadables` list.